"Lead with the outcome" is the opening of a brevity prompt for Claude Fable 5. It asks that the first sentence after finishing be the TLDR, saying what happened or what was found, with supporting detail and reasoning placed afterward. Readability ranks above conciseness in this prompt. Output therefore shrinks through selection, dropping details that don't change what the reader would do next. Compression into fragments, abbreviations, jargon or arrow chains like A → B → fails is ruled out.